To save a review cycle, an engineer at a visual-effects studio packs two edits into one commit: she switches off the safety flag on the Slack channel resource for a finished film and, in the same change, points it at the next film's channel. The plan still fails.

The Terraform provider for Claude Tag reads `deletion_protection` from state, not from the configuration. State still says `true` while this plan is being made, so a single apply can't both turn protection off and remove the channel, and changing `slack` removes the old one.

Split the work. First apply only this on the `anthropic_beta_claude_tag_slack_channel` resource:

```hcl
deletion_protection = false
```

Add `enabled = false` to its settings if Claude is on there. Then make the destructive change in a later apply. Removal is permanent and takes sessions and memory along. The Claude Tag API is a Claude Enterprise beta.